Product tags keep changing in a furniture store's catalog, although the developer halted the tagging agent an hour ago and its list of sessions shows nothing at work. The catalog-manager agent calls the tagger as a helper.

On a self-hosted Claude Managed Agents server, that manager is a coordinator and the tagger is its subagent. Pausing the subagent doesn't pause the coordinator's session. That session's sandbox can keep its access, and the subagent's calls can start or finish even at `paused`. The paused agent's session list leaves these sessions out. Look for sessions that have the tagger in `agent.multiagent` (`Agent.Multiagent` in C# and Go), and pause each of those coordinators, with its own ID in the URL:

```bash
curl "$ANTHROPIC_BASE_URL/v1/agents/agent_local_011CYm1BLqPXpQRk5khsSXrs/pause" \
  -sS \
  --fail-with-body \
  -X POST \
  -H "x-api-key: $ANTHROPIC_API_KEY" \
  -H "anthropic-version: 2026-10-21" \
  -H "anthropic-beta: managed-agents-2026-04-01"
```

The pause ends the sandboxes of the coordinator's sessions, idle ones included.